**Interview question: critique this event loop**

*Prompt.* A candidate is shown a plan for a client of a Claude Managed Agents (beta) session with async tools, where the agent keeps working while its tool calls are open. The plan: wait for `session.status_idle`, gather every pending call, have an operator review the batch, and send all the answers in the order the calls arrived. What should change?

*A strong answer raises four points.*

1. **The trigger is wrong.** Other work keeps the session `running`, so the idle event, or a webhook for the call, might never arrive. The client should hold an event stream open and react to each call's own event.
2. **Batching can stall the session.** The server can hold back a call until others are answered. A client that waits for more calls before replying might be waiting for something that its own silence is blocking.
3. **Arrival order isn't required.** Results and confirmations can be sent in any order, and while the session is `running`. One rule does apply: for a custom tool call that needs confirmation, the confirmation goes ahead of the result.
4. **Review is driven by a field.** A call needs review when its `evaluated_permission` is `ask` (`evaluatedPermission` in Java and PHP, `EvaluatedPermission` in C# and Go), whether the event is `agent.tool_use`, `agent.mcp_tool_use` or `agent.custom_tool_use`. The client sends `user.tool_confirmation` with the decision and reads the stream throughout.

*Follow-up.* "While the operator thinks, is the agent paused?" It isn't. Only the waiting call is held, and the rest of the agent's work proceeds, which matters to anyone who counts on an approval to hold back an action. Good candidates add that the client needs a handler for each of the agent's custom tools and for each call that can need confirmation.